The agent in the Linear × Claude Managed Agents bridge quickstart has the full toolset (`bash`, web fetch) set to `always_allow`, runs in a sandbox with unrestricted egress, and has nobody approving its steps. Its prompt is issue text that any Linear workspace user can write, so skill.md says to treat it like running a script a stranger wrote. Secrets stay out of the sandbox, and credentials for a mounted repo or added MCP tools get scoped to what a hostile issue should be able to touch. `environments/linear-assistant.yaml` is where networking switches to `limited` with an allowlist.